**Declaring the wait tool for async tools**

The wait tool was introduced with async tools on the Messages API on December 9, 2026. Async tools let an application answer a slow call with a `tool_result` whose `status` is `"running"` and send the result afterward. You declare the wait tool in the request's `tools`. On a model that supports async tools, Claude calls it when nothing remains to do or say until a result comes in. Updating to the latest SDK version provided the types.